**Will Nightfall block someone from pasting a secret into Claude?**

*I figured that once we connect Nightfall to Claude Enterprise, it stops sensitive uploads before they go through.*

It won't block them, because Nightfall AI's Claude Compliance API integration is monitor-only. The Compliance API lets security platforms monitor Claude activity, and Nightfall uses it to detect sensitive data in Claude Enterprise chats and file uploads: PII, PHI, PCI, secrets, and source code. What you get is admin alerts, end-user notifications, and an audit trail, all in the same workflow as Nightfall's other SaaS connectors. Plan on treating it as detection and follow-up. The Nightfall AI setup guide explains how to connect it after your Primary Owner enables the Compliance API.